Claude Desktop learns that a Claude Enterprise organization's HIPAA configuration is on from a status it gets through the same host that it uses for update checks and Claude API requests: `api.anthropic.com`. Signing in, loading the Claude Desktop interface, and getting the organization's settings depend on a different host, `claude.ai`. The setup for local Cowork sessions under HIPAA relies on both being reachable through the proxy and firewall.